"Claude can code, experts still matter: building BioKEA's biodiversity stack" is the title of a Code with Claude session. It presents the work of a scientist-founder who built BioKEA's full biodiversity discovery stack, with Claude serving as the primary coding partner throughout that build. The title pairs two ideas: Claude is able to write code, and human experts remain important.